**Four checks for a skill's instructions**

Four questions cover Anthropic's advice on writing instructions for a Claude skill. Is each instruction specific enough to act on? Are errors handled? Are the files bundled with the skill referred to clearly? Has detailed documentation been moved out of SKILL.md, the skill's main file, so that it stays focused, a practice called progressive disclosure? These correspond to the four items under "Best practices for instructions" in "The Complete Guide to Building Skills for Claude".